**My query ran happily with only a start date. Now I'm adding daily buckets for a chart. Anything else to change?**

Yes, add an end date. The Usage and Cost Analytics API (beta) requires `ending_at` whenever `time_bucket_width` is set, whether the width is `1m`, `1h` or `1d`. A week of daily buckets uses these query parameters:

```
starting_at=2026-09-01T00:00:00Z&ending_at=2026-09-08T00:00:00Z&time_bucket_width=1d&order_by=time
```

Should you later want minute-level detail, the allowed range shrinks: with `time_bucket_width=1m`, one request can span at most 24 hours instead of the general 31 days, so longer periods need several requests. Both rules hold for `GET /v1/organizations/analytics/usage` and `GET /v1/organizations/analytics/cost`.